**Q: I summed every row from the Claude Enterprise per-user cost report and the total is lower than our real spend. Where did the rest go?**

The legacy `GET /v1/organizations/analytics/user_cost_report` endpoint counts only cost attributed to a user account. Anything with no user account behind it is excluded. Code Review usage and Claude Tag (Claude in Slack) usage in Slack channels are two examples, so a sum of per-user rows will miss them.

To see all cost broken out by product, call the cost report grouped by product:

```
GET /v1/organizations/analytics/cost_report?group_by[]=product
```

Use the per-user report, which needs a Claude Enterprise plan and a `read:analytics` key, to rank people by spend. It does not give an organization-wide total.